**We're on Claude Team. I thought I could add Salesforce for only our development staff, but I can't find the option. Where is it?**

The Team plan doesn't have that option. Once an Owner adds a connector (a link between Claude and a system such as Salesforce) under Organization settings > Connectors, it is available to all staff. Limiting who uses it on Team is therefore a rule that you write into your AI use policy rather than something a setting enforces. You can still restrict what the connector may do, but that limit is organization-wide. Claude Enterprise is different: its custom roles let you grant a connector, or individual actions within it, to specific groups, so there the restriction can be an actual setting.